# How to Start the Zoom Chatbot Project from the Zoom Plugin

The Zoom plugin is a partner-built Claude plugin for planning, building and debugging Zoom integrations, published in the anthropics/knowledge-work-plugins GitHub repository. Its team-chat skill contains an example guide titled "Chatbot Setup - Complete Working Example". The guide builds an interactive Zoom chatbot from scratch in Node.js and describes its own code as "complete, production-ready code." These are its opening steps.

**1. Meet the prerequisites.** Finish the environment setup first. Then have five values ready: the Bot JID (the bot's address-style identifier), Client ID, Client Secret, Account ID and Secret Token. A .env file must hold these credentials.

**2. Create the project and install three packages.**

```bash
mkdir my-zoom-chatbot
cd my-zoom-chatbot
npm init -y
npm install express dotenv node-fetch
```

**3. Arrange the files.** The webhook handler sits under `routes/`, and three utility files sit under `utils/`.

```
my-zoom-chatbot/
├── .env
├── .env.example
├── package.json
├── server.js
├── routes/
│   └── webhook.js
└── utils/
    ├── auth.js
    ├── chatbot.js
    └── validation.js
```

**4. Fill in .env.** Five variables carry the Zoom values, and a sixth sets the port to 4000. Replace each placeholder with your own value. The bot's JID takes the form of an address at xmpp.zoom.us, and the webhook secret token is stored under the name `ZOOM_VERIFICATION_TOKEN`.

```bash
# .env
ZOOM_CLIENT_ID=your_client_id_here
ZOOM_CLIENT_SECRET=your_client_secret_here
ZOOM_BOT_JID=v1abc123xyz@xmpp.zoom.us
ZOOM_VERIFICATION_TOKEN=your_webhook_secret_token
ZOOM_ACCOUNT_ID=your_account_id

PORT=4000
```